Rafael, an executive assistant, installed a calendar app and expected it to manage his director's Zoom meetings as well as his own. Zoom does let users with Schedule Privilege or role-based access act on behalf of other users, according to the API Architecture guide in the Zoom plugin's rest-api skill. An app carries an extra condition, though. If a Zoom app accesses resources belonging to a user other than the one who installed it, that other user must have authorized shared access permissions. In Rafael's case, he is the installer and the director is the other user, so the director has to authorize shared access before the app can reach her meetings. Rafael's Schedule Privilege alone does not remove that requirement for the app.